An estate agent, Lena, shared 8MB room photos with Claude on claude.ai, then asked a contractor to automate the job for a dozen photos at once through the Claude API. The contractor needed to know that the two products had different image limits. As recorded in the evaluation of the Claude Cookbook guide "Retrieval augmented generation", published July 2, 2024, the file size limit at that time was 5MB per image for the API and 10MB per image for claude.ai. The count limits ran the other way: 20 images per API request and 5 images per turn on claude.ai. Under those figures, Lena's 8MB files fit claude.ai but had to be reduced to 5MB or less for the API. Twelve photos fit in one API request but needed three turns on claude.ai.